An approver who receives an uncertain contract term is told exactly which question is theirs to decide and why the term couldn't be placed with confidence inside the playbook's fallback range. Narrowing the issue from there is the approver's job and is not done by the skill that drafted the message. Anthropic built this handling into the escalation-flagger skill, found in the commercial-legal plugin of its claude-for-legal GitHub repository.